**Test sessions passed. Anything left before I call the Agent Proxy egress switch done?**

Three checks close out the move of Claude Code self-hosted runners to the egress rule for the self-hosted Agent Proxy (public beta):

1. Check the runner's tokens, unless the runner registers directly.
2. Check the egress rule from a throwaway runner, meaning a container or VM started from the runner image under the same rule and with the same hosts entry. Include the outside firewall check and the inbound checks.
3. Confirm that the rule selects the tag, account or labels of a runner that your `spawn-runner` hook or fleet started.